**Q: Weird one. My `for await` loop over a `MessageStream` in the Anthropic TypeScript SDK printed some early events that my `streamEvent` listener never got. I thought those two always saw identical events. Bug?**

This is intended behavior. The `streamEvent` listener has the signature `(event: MessageStreamEvent, snapshot: Message) => …`, where the snapshot is the message accumulated so far. Before the `message_start` event there is no snapshot yet, so `streamEvent` isn't fired for anything that arrives earlier than `message_start`.

Both `for await` and `.toReadableStream()` do yield those early events. If you need them, read the stream in one of those two ways:

```ts
for await (const event of stream) {
  console.log(event); // includes events that arrive before message_start
}
```